**So I'm building a little Claude Managed Agents helper that summarizes changelog pages from links I already have. Should I flip both web tools on just to be safe?**

No, enable only the one the job uses. The prebuilt toolset `agent_toolset_20260401` has two web tools with separate purposes: `web_search` searches the web for information and is how an agent finds pages, while `web_fetch` fetches content from a URL and is how it reads one. Your helper already has its links, so it needs `web_fetch` alone:

```json
{
  "type": "agent_toolset_20260401",
  "configs": [
    { "name": "web_fetch", "enabled": true },
    { "name": "web_search", "enabled": false }
  ]
}
```

Because you know the sites in advance, put them in `allowed_domains`. Under `limited` networking, add them to the environment's `allowed_hosts` too.